**Tracking helper agents without needless null checks**

Elin is drawing a live timeline for a TypeScript Agent SDK app that hands work to helper agents. She typed her handler's argument as the general base type, so the compiler treats each helper's ID and kind as possibly `undefined`, and her code is full of guards.

The fix is to use the input type of the `SubagentStart` hook event. On `BaseHookInput`, which every hook input extends, `agent_id` and `agent_type` are both optional. `SubagentStartHookInput`, identified by `hook_event_name: "SubagentStart"`, declares both as required strings.

```typescript
const running = new Map<string, string>();

function onStart(input: HookInput) {
  if (input.hook_event_name !== "SubagentStart") return;
  running.set(input.agent_id, input.agent_type);
}
```

Narrowing the `HookInput` union by `hook_event_name` gives Elin plain strings for this event. A handler typed only as `BaseHookInput` still has to allow for both fields being absent.